**Q: My bot joins the meeting through the Zoom Meeting SDK on Windows, but I never get any video frames. What setup might I have skipped?**

The Zoom plugin's troubleshooting guide describes this problem as `onRawDataFrameReceived()` never firing, or `onRawDataStatusChanged()` firing without any frames. Its checklist has five items. Call `StartRawRecording()` after joining the meeting. Subscribe to video streams with `Subscribe(userId, Raw_Video_On)`. Implement the `IZoomSDKRendererDelegate` interface correctly. Create the raw data helper with `CreateRawdataRenderer()`. Finally, set the renderer delegate with `setRawDataResolution(...)` and `subscribe(...)`. For the complete workflow, the guide refers readers to a separate Raw Video Capture Guide.